**I trusted my project folder in Claude Desktop ages ago, yet my shortcut link still pops up a confirmation every time. Is something broken?**

Nothing is broken, and the dialog is expected. Claude Desktop treats any folder supplied through a link as untrusted, and it always shows a confirmation dialog before adopting that folder as the working directory. Having trusted the folder earlier doesn't skip the check. The rule covers the `folder` parameter in both `claude://code/new`, which starts a Claude Code session, and `claude://cowork/new`, which starts a Claude Cowork session. A link like this one will prompt each time it's opened:

```
claude://code/new?folder=%2FUsers%2Fme%2Frepo
```

If you build buttons with such links, tell users to expect the confirmation step.